A fitness coaching startup runs different Claude models for workout plans, chat and long reports. Its backend engineer wants a startup check confirming that each configured model can have refusals retried automatically on another model.

That retry is server-side fallback, in beta on the Claude API and Claude Models on Google Cloud (Anthropic managed) with the header `server-side-fallback-2026-07-01`. Ten models from four families support it:

- Sonnet: `claude-sonnet-5-5` and `claude-sonnet-5-6`
- Opus: `claude-opus-5`, `claude-opus-5-5` and `claude-opus-5-6`
- Mythos: `claude-mythos-5-1` and `claude-mythos-5-2`
- Fable: `claude-fable-5`, `claude-fable-5-1` and `claude-fable-5-2`

The check can compare each configured ID with these ten exact strings before the code adds `fallbacks="default"` to a request.